**Briefing: real history and sample data in the On-Call Kit**

Anthropic's On-Call Kit (`anthropics/oncall-kit` on GitHub) places Claude in a team's incident channel. According to its README, when an alert fires Claude investigates and posts a first-pass diagnosis with a link behind every claim. A human decides what to do, after which Claude watches the fix land and writes down what was learned. The kit accompanies the blog post at https://claude.com/blog/ai-ci-cd-on-call about building a CI on-call with Claude. It is a reference implementation that is not maintained and does not accept contributions.

Anyone browsing the repository should keep two kinds of incident material apart.

**A team's own incidents.** The kit's guided setup drafts playbooks from the incident history of the team that adopts it, including alert threads, so the playbooks are not written from scratch. The kit's skills, which are markdown instruction files that each tell Claude how to do one job, name no specific vendor. They refer to capabilities such as the log store, the pager and the code host, and a generated file, `STACK.md`, maps each capability to the tool that the channel has connected.

**Fictional fixtures.** The directory `test-fixtures/corpus/threads/` holds invented incident threads that serve as test fixtures. `INC-2004.md` is an example, and its title carries the label "FICTIONAL — test fixture". It reads like a chat exchange dated 2026-05-18, in which Jordan Lee reports integration tests that did not run after a regex change and Priya Shah traces the cause to a skip-filter over-match and calls for a revert. The people, dates and events are made-up sample data, so the thread should not be cited as an incident that happened.